Skipping your own encryption key is allowed: the workspace then relies on an Anthropic-managed key. Skipping your own storage bucket is not, because the beta Enterprise Frontier Safeguards on Claude Models on Google Cloud (Anthropic managed) can't be used without it. To add the bucket, plus a key if you want one, open platform.claude.com/data-controls/retention in the Claude Console and choose **Organization** at the top. That address is the Data retention page.